**The Attest button can't be clicked and there's a note about a comment not loading**

*I'm new to the Security posture page in claude.ai. An attestation says "This attestation may have a comment that couldn't be loaded." Should I clear it and start over?*

No, leave the attestation in place. Your first move is to reload the page and then try the save again. This message is visible in two places: on the attestation itself and in the dialog box. While it shows in the dialog box, you cannot click **Attest**, which matches what you describe. Clearing is the wrong fix here because it permanently deletes any comment on the attestation and might not make the message go away.